**Q: I hear Claude Sonnet 5.6 is strict about conversation history. What should I clean up before switching?**

Make your conversations append-only, so nothing already sent gets altered. When you return a thinking block, the Messages API checks that the system prompt, tools and earlier messages before it are unchanged, and by default it returns a 400 error otherwise. Prepare this way:

1. Search your code for edits to earlier turns. If a product such as the Claude Agent SDK manages your history, there might be nothing to change.
2. Replace every edit you find. Instructions or tools, for instance, can be changed without an edit.
3. Pin the tool list of any MCP server whose list can change.
4. Test on Claude Sonnet 5.6, outside a batch.